Suppose Claude in Slack stays blocked on `example.com` after an admin allowed `*.example.com` or `www.example.com`. Neither value covers the bare hostname, because the wildcard leaves out `example.com` and the `www` name counts as a separate host. Redirects, CDNs and sign-in hosts cause a similar failure by sending the request somewhere not yet allowed. Read the hostname that Claude reports in the thread and allow it, since each Claude Tag domain entry must match the host actually requested.